**Q: Searching a site means click the box, type, hit Enter. Is that always three separate API round trips with Claude's browser tool?**

It doesn't have to be. The browser use tool (`browser_toolset_20260801`) allows several member tool calls in a single assistant turn, which is called a batch action. Your search could arrive as `left_click`, then `type`, then `key`, all in one response.

Your executor, the code that drives the browser, runs a batch sequentially in the order the blocks appear. Later calls usually depend on earlier ones: the typing needs the click to have happened, and Enter needs the text to be there. After running them one at a time, return a result for each call together in your next request.